Mid-conversation system messages let a developer append a system message partway through a Claude API conversation. They work on the models that accept them, so support needs to be confirmed for the model in use. Turn-scoped messages are a variant that has its own beta header. The feature also has a documented effect on the prompt cache.